The workflow of escalation-flagger, a skill in Anthropic's claude-for-legal commercial-legal plugin, ends with Step 5, "Record the escalation." If the team uses a ticket system or approval workflows in a CLM (contract lifecycle management) tool, the escalation is logged there. If it doesn't, the review memo gets a note that the escalation was sent, to whom, and when. The aim is that the next person who reads the memo sees the status.